Real customer traffic should wait after a company selects its bucket for a Claude Platform workspace with Enterprise Frontier Safeguards (EFS). The step to finish beforehand is confirming that the change to the bucket is in effect. Sending traffic earlier risks data landing in Anthropic-managed storage in place of the company's bucket, and the data concerned is Sealed Safety Data.